An adjudicate-time check is one of the two proposal types in the fraud-detection skill of Anthropic's anthropics/healthcare repository. It is a markdown file kept in this directory:

```
$CLAUDE_HEALTHCARE_DATA/fraud-detection/checks/
```

It suits a pattern that needs judgment but recurs enough to codify. The prompts for the skill's adjudicate stage, where Claude weighs judgment calls on findings, and for its synthesize stage read the directory, so checks accumulate per payer without any code changes.